A custom tool can execute even though an interrupt already closed its call. In Claude Managed Agents with the Python SDK, this happens when the interrupt lands before the tool has begun, such as during the time a person spends on the approval prompt. The client pattern with this gap is the simple streaming loop, the single loop over `client.beta.sessions.events.stream(session.id)` that answers `agent.custom_tool_use` events by their `evaluated_permission`.